Roughly 350,000 sensor tags and 47,000 documents, covering all of a shingle manufacturer's plants, make up the one knowledge base behind that company's Claude connections. Access follows the person: Claude is limited to information that the employee working with it is already able to view. David Humphreys, CEO of TAMKO Building Products, where the system runs, told Anthropic that this makes it secure by design.